A developer who wants people to log in to an application with the Claude account they already have uses Sign in with Claude, which runs through `auth.claude.com`. Its release status matters when planning a launch. Anthropic offers it as a Beta Service, so an endpoint, a parameter or a behavior that the integration relies on today can change while the beta lasts. Anthropic also warns that this prerelease software might not be suitable for production use.